Trial and error is how one developer of a home-inventory app finds out what Claude can do through Google Cloud: write a throwaway script, send the request, and see what comes back. There is a direct way to look it up.

Claude's Features overview leads to a page for each feature, and that page has an **Availability** section naming every offering that supports the feature. The developer first confirms which offering the app uses, since there are two: Claude Models on Google Cloud (Anthropic managed), reached at `claude.googleapis.com`, and Claude Models on Google Cloud (Google managed), reached at Agent Platform hosts such as `aiplatform.googleapis.com`. Then the developer checks for that exact name under Availability, reading the words in parentheses, because seeing one offering listed does not confirm the other.

For a wider view, each offering's own page also has a section on feature support.